**The ask button in the `/diff` pane**

A file listed in Claude Code's `/diff` pane, which shows the session's uncommitted changes, has an ask button. Pressing it arms that file, so that its hunks travel with the person's next prompt as context. This happens once. Files shown from a past turn have no ask button.